A plain-text config file can be committed to a repository or copied from one customer to another, which makes it the wrong home for commercially sensitive numbers. Anthropic's Claude for Manufacturing plugin therefore directs such values, gathered by its `onboarding` skill, to the encrypted or secret side of config and allows everything else to stay in the clear. This storage requirement is the first rule set out in the plugin's `shared/secret-config.md`.